Grace is the only person at her agency who can open the agency-wide settings for Claude for Government. She is setting up the new deployment and has a long leave coming. Her plan was to write instructions for an organization owner to follow while she is away.

An organization owner could not follow them, because only tenant administrators can open the tenant admin portal, and that list is separate from roles inside an organization. When first setting up a tenant, the agency's overall deployment, the tenant administrator should add at least one more tenant administrator so that they are not the only person with tenant-level access. Grace does this on the Admins page of the tenant admin portal. It matters because tenant-level access is obtained by asking an existing tenant administrator to add the person there.